**I figured the 24-hour schema cache only applies to JSON responses from Claude, not to tool definitions. Correct?**

Not for strict tools. Strict tool use, where you set `strict: true` on a tool so that tool names and inputs are validated against the schema, goes through the same grammar pipeline as JSON outputs (`output_config.format`). The data handling is therefore the same for both halves of Claude structured outputs.

In practice, the JSON schema is cached for up to 24 hours since last use, while your prompts and Claude's outputs are not stored beyond the response, apart from model-specific retention requirements, legal compliance, or combating misuse. Eligibility for zero data retention (ZDR) is qualified for strict tool use too, and restrictions apply to Covered Models.